`make stop-session` stops a running agent session in riv2025-long-horizon-coding-agent-demo, Anthropic's archived AWS re:Invent 2025 demo of an agent that builds full-stack apps from GitHub issues. The target takes a `SESSION_ID` value, which is the session ID taken from the comment on the GitHub issue.

```bash
make stop-session SESSION_ID=<session-id-from-issue-comment>
```